`scheduled-digest/` is a folder in the `merchant-agent/managed-agents` directory of the anthropics/commerce-agents repository, which holds Claude-based shopping and merchant agents. It contains a headless digest run meant to be started by a job scheduler. Although the folder is stored with the Managed Agents files, the run itself uses the repository's Messages API runtime.